Before any non-disclosure agreement (NDA) is executed in a sell-side M&A process, the seller's side needs a way to find out whether buyers are interested while keeping the company's identity hidden. An anonymous one-page summary, written to be compelling, does that job and is called a teaser. Anthropic's anthropics/financial-services repository on GitHub has a skill for drafting this document: it is named `teaser` and belongs to the Investment Banking plugin.